A compliance manager at a manufacturer worries that attackers will use AI to turn old flaws in the company's software into working attacks faster than her team can patch. She picks up Jason Clinton's "Zero risk isn't the job: a CISO's guide to agentic AI" hoping for help. Clinton, Anthropic's Deputy CISO, confirms the concern: AI is collapsing the time between a vulnerability existing and a working exploit. Anthropic expected that, in the months after the guide, AI models would find vast numbers of bugs that had sat unnoticed, sometimes for years, and chain them into working exploits. He calls closing these gaps a top priority. The CISO guide itself focuses on internal risks, though, so for this external threat she should read Anthropic's separate document, "Preparing your security program for AI-accelerated offense."